`inquiry_state: stale` on a claude-for-manufacturing intake form marks an inquiry that has gone stale waiting on the customer. The intake form contract gives the `quote-build` skill two options in that case: quote with exclusions naming the unanswered questions, or do not quote. The contract adds a firm warning alongside them: "Never read stale as declined".